**Getting the spring-ai-examples repository and setting the keys**

The `spring-ai-examples` repository holds the Java Spring AI client example for the Model Context Protocol (MCP), a chatbot that uses Claude and Brave Search. Setup consists of cloning the repository, changing into the example's directory and exporting two environment variables:

```bash
git clone https://github.com/spring-projects/spring-ai-examples.git
cd spring-ai-examples/model-context-protocol/web-search/brave-chatbot
export ANTHROPIC_API_KEY='your-anthropic-api-key-here'
export BRAVE_API_KEY='your-brave-api-key-here'
```

Both `ANTHROPIC_API_KEY` and `BRAVE_API_KEY` must be kept secure.